**Which RBAC Roles administrators can edit or remove**

Administrators of a Claude Enterprise organization can change and delete some RBAC Roles but not others. The roles that Anthropic provisions are locked against both actions, and the Claude API marks them with `source.type` equal to `"built_in"`. Roles that administrators are free to modify or delete carry `source.type` equal to `"custom"`. Both markers show up in results from List RBAC Roles (`GET /v1/organizations/rbac_roles`), an Enterprise-only endpoint, and other `type` values may be added later.